Business+ accounts get these limits on the main Zoom REST API, according to the rate-limits reference in the partner-built Zoom Plugin for Claude: Light endpoints accept 80 requests per second, Medium endpoints 60 per second, Heavy endpoints 40 per second and Resource-Intensive endpoints 20 per minute. On top of those rates, Heavy and Resource-Intensive requests share a single daily limit of 60,000 between the two categories.